`authorization_request()` is the Python function that prepares Step 1 of Sign in with Claude (Claude Platform, beta). Call it on each click, store the result in the user's session, and reply with a 302 to `authorize_url`. `CLIENT_ID` and `REDIRECT_URI` hold the app's registered values.

```python
import secrets
from urllib.parse import urlencode
from authlib.oauth2.rfc7636 import create_s256_code_challenge

AUTH = "https://auth.claude.com"

def authorization_request() -> dict:
    state = secrets.token_urlsafe(32)
    nonce = secrets.token_urlsafe(32)
    code_verifier = secrets.token_urlsafe(64)
    code_challenge = create_s256_code_challenge(code_verifier)
    query = urlencode(
        {
            "response_type": "code",
            "client_id": CLIENT_ID,
            "redirect_uri": REDIRECT_URI,
            "scope": "openid email",
            "state": state,
            "nonce": nonce,
            "code_challenge": code_challenge,
            "code_challenge_method": "S256",
        }
    )
    return {
        "state": state,
        "nonce": nonce,
        "code_verifier": code_verifier,
        "authorize_url": f"{AUTH}/oauth/authorize?{query}",
    }
```